# Comparing per-session overrides for three Claude Code agent settings

Several Claude Code settings have a matching flag or environment variable, and the pairs do not all interact in the same way.

| Setting | Override | Relationship |
| :- | :- | :- |
| `teammateMode` | `--teammate-mode` flag | The flag wins for one session |
| `processWrapper` | `CLAUDE_CODE_PROCESS_WRAPPER` variable | The variable wins |
| `disableAgentView` | `CLAUDE_CODE_DISABLE_AGENT_VIEW` variable | Off from either side stays off |

**`teammateMode`** picks where agent team teammates are displayed. A value such as `{ "teammateMode": "auto" }` may live in any settings file, and Claude Code still honors one that an older version left in `~/.claude.json`. Passing `--teammate-mode` replaces the stored choice for that session alone.

**`processWrapper`** names a corporate launcher that goes in front of the background processes Claude Code starts, for example `{ "processWrapper": "/opt/corp/launcher --profile claude" }`. The value is an argv prefix, Claude Code's own command line is appended to it, and the launcher must `exec` into Claude Code and follow the launcher contract. It is limited to macOS and Linux, to user or managed settings, and to v2.1.210 or later, and background processes are unwrapped when it is unset. `CLAUDE_CODE_PROCESS_WRAPPER` takes precedence over the key. Background sessions, however, keep to the launcher that the background service started with.

**`disableAgentView`** has a one-way relationship with its variable. `CLAUDE_CODE_DISABLE_AGENT_VIEW` turns agent view off for one session, and a `false` in settings cannot undo that. Likewise, when the setting is `true`, the variable has no power to restore agent view.